A deal desk coordinator wants one summary per contract that shows what is going out, whether it passed its checks and who signs when. The /signature-request skill in Anthropic's Legal Productivity Plugin defines such a report, headed "Signature Request: [Document Title]".

Its template opens with Document Details: the type (MSA, NDA, SOW, Amendment and so on), the parties and the page count. The Pre-Signature Check follows, marked PASS or ISSUES FOUND, with a list of any issues needing attention before sending. The Signing Configuration is a table:

```markdown
| Order | Signer | Email | Role |
|---|---|---|---|
| 1 | [Name] | [email] | [Party A Authorized Signatory] |
| 2 | [Name] | [email] | [Party B Authorized Signatory] |
```

The report ends with CC Recipients (name and email), a Status and Next Steps. The coordinator finds the check result in the second heading and the signing sequence in the table.